Until February 24, 2025, a new prompt in the Claude Console began at a value of 0 for a setting whose default in the Claude API was 1. Anthropic removed the mismatch that day by moving the Console to 1 for newly created prompts, without touching any existing saved prompt. The setting in question was the default temperature.